Lars adapted a published notebook for his library's catalogue assistant. He loaded new records into the newest database object, reran the tests, and noticed that the search scores reflected those records while the final-answer test seemed unaware of them.

The explanation is in the Level 3 evaluation code of the Claude Cookbook's retrieval augmented generation guide (July 2024). The two Python calls receive different databases:

```python
evaluate_retrieval(retrieve_advanced, eval_data, level_three_db)
evaluate_end_to_end(answer_query_advanced, level_two_db, eval_data)
```

The retrieval evaluation, which scores the documents that Claude re-ranks, uses `level_three_db`. The end-to-end evaluation, which scores the final answers from `answer_query_advanced`, is given `level_two_db`, the database from Level 2 (summary indexing). Since Lars changed only the Level 3 data, he passes `level_three_db` as the second argument of `evaluate_end_to_end` so that both tests search the same records.